Finding slow requests, finding error patterns in logs, comparing Tempo traces and analyzing Loki labels are four tasks reflected in the tool names of a Grafana plugin for Claude. In that order, the tools are `find_slow_requests`, `find_error_pattern_logs`, `diff_tempo_traces` and `analyze_loki_labels`. They are part of the Grafana MCP Server, which gives access to Grafana dashboards, datasources, alerting, and more, and is added to Claude from its marketplace listing.